**`disableWslSessions` in Claude Desktop on 3P**

`disableWslSessions` ("Block WSL sessions") is a boolean key for Claude Desktop on 3P (third-party deployments), available since 1.19367.0. It blocks Code sessions inside WSL, where Windows endpoint policy does not reach. When it is unset, WSL sessions are blocked on managed devices. The key can be set only in an MDM profile, so the local configuration file, a bootstrap server and the Admin Console cannot deliver it. On a device with any managed configuration, only a machine-wide `false` in `HKLM` allows WSL sessions.